Carlos manages workstations at an engineering firm. Each one has Claude Code managed settings that define a connection, some restrictions, a few allow rules, and a default permission mode. He plans to keep them beside the Enterprise Admin Console by adding `forceLoginOrgUUID`, and he wants to know which side wins.

While a developer is signed in, the console's connection replaces the computer's connection. Some managed settings also stop applying, and Carlos should move those into the console and fix any conflicts between the two before he rolls out.

Other parts carry on. The computer's restrictions and allow rules apply together with the console settings. The computer's default permission mode stays in effect.